**At what point does Managed Agents check my permissions on Claude Models on Google Cloud (Anthropic managed)? Continuously?**

The check happens at creation. Managed Agents works on this platform through its Google Cloud SDK client (in Python, the beta `AnthropicGoogleCloud`), and access is verified when a session or a deployment is created. It isn't verified again while that session or deployment runs.

As a result, revoking an identity's access is not an off switch. Suppose a service account starts a session and you then remove its `roles/claude.user` role: the session keeps going, and a deployment that the account created keeps its scheduled runs. You have to stop them directly. Send a running session a `user.interrupt` event by itself, and pause or archive a deployment.